**Q: How does Anthropic train Claude to spot hidden malicious instructions on websites? Where do the example attacks come from?**

Anthropic trains Claude against a growing library of prompt injection attacks, meaning instructions hidden in content to redirect an AI agent. The library draws on three inputs: Anthropic's internal automated attackers, external red-teamers and real-world monitoring. When a new attack succeeds against a current model, it is added to the library, where it informs the training of future models and of deployed safeguards so that they learn to recognize it. In its August 2026 Claude in Chrome announcement, Anthropic said it had made Claude substantially more resistant to these attacks since November 2025, when it first wrote about its prompt injection defenses for browser use.